To work out how much of a merged pull request came from Claude Code, the lines it added are compared with Claude Code sessions that touched those same files. Pull requests are analyzed whichever branch they were merged into. This matching is called PR attribution, and it happens only when an organization on a Team or Enterprise plan has turned on contribution metrics (public beta) for its Claude Code analytics. GitHub Enterprise Server repositories get usage metrics only, as do organizations that use Zero Data Retention or customer-managed encryption keys.